**Claude's reply holds both a summary and a category. In Python, how do I pull out just the category so I can assign the ticket?**

If your prompt asks for the summary in `<summary>` tags and the category in `<intent>` tags, a regular expression can extract each one independently:

```python
import re

summary_and_intent = """<summary>The user asks where their order is.</summary>
<intent>Order Tracking</intent>"""

intent_match = re.search(r"<intent>(.*?)</intent>", summary_and_intent, re.DOTALL)
intent = intent_match.group(1).strip() if intent_match else ""

summary_match = re.search(r"<summary>(.*?)</summary>", summary_and_intent, re.DOTALL)
summary = summary_match.group(1).strip() if summary_match else ""
```

This works because each part of the response sits in its own XML tags. Once they are separate values, your application can act on either one alone. For assignment, you can use only `intent` to decide who gets the ticket and leave `summary` out of that decision.